In turn two of a test conversation, a Claude-based support assistant misreads which product the customer owns. Turns three and four are clear and reasonable given that misreading, and a grader that looks at each of them alone would pass both. The customer still ends up with the wrong answer. This gap between individual replies and the final result is the weakness of per-turn grading. An eval for a Claude app therefore scores the conversation outcome by default and switches to per-turn scores only on an explicit request.